An IT administrator is asked to hook the legal team's assistant up to the places where requests, files and tasks already live, and she needs to know which systems fit. Anthropic's Legal Productivity Plugin connects to tools through MCP (Model Context Protocol) servers, grouped by category. Chat tools such as Slack and Teams serve team requests, notifications and triage. Cloud storage such as Box and Egnyte holds playbooks, templates and precedents. An office suite, Microsoft 365, supplies email, calendar and documents. A project tracker, Atlassian (Jira/Confluence), handles matter tracking and tasks. Those four categories are not the whole set. For the team's signing tool she should open the plugin's CONNECTORS.md file, which gives the full list of supported integrations, including CLM (contract lifecycle management), CRM (customer relationship management), e-signature and additional options.